A developer adding Claude to an older Rust project for greenhouse sensor reports runs `cargo add anthropic`, pastes in a sample, and finds that its types don't match the crate. `Cargo.toml` shows a version beginning with 0.0.

That version is a different library. The official Claude API Rust SDK, which is in beta, starts at `anthropic` 0.1.0. Versions 0.0.x are a community crate with a different interface, so code written for the official SDK doesn't fit them.

When `cargo add` picks 0.0.x, either the toolchain or the project's `rust-version` is too old; the official SDK requires Rust 1.94.1 or later. The fix is to remove the crate, update whichever is out of date, and add it again:

```bash
cargo remove anthropic
# update the toolchain or the project's rust-version
cargo add anthropic
```